In mid-2024, Hana, an operations analyst, wanted to see how Claude handled her team's typical questions before asking engineering to build anything. She needed a place to try things out. A reference answer in the evaluation set of the Claude Cookbook guide "Retrieval augmented generation" (July 2, 2024) named two places where users could experiment with Claude: claude.ai and Anthropic's web Console. Hana could take her sample questions to either one. In the guide's recorded evaluation, the Claude 3.5 Sonnet judge rejected an answer that listed the API Quickstart and Workbench instead, because it missed both claude.ai and the web Console. This pairing describes what the reference answer stated as of July 2024.